`analyzing-test-flakiness` is the Quality Supervisor component that finds genuinely flaky tests in a Qase project. The plugin's Claude marketplace listing defines these as "cases that both pass and fail." The component separates such cases from tests that are simply broken, and it is meant for use when someone asks which tests are flaky, unreliable or unstable.